Sixteen Claude model IDs can serve eligible customers whose safety data goes to a bucket held by you or by them. They are `claude-haiku-4-5-20251001`, `claude-haiku-5-5`, `claude-sonnet-4-6`, `claude-sonnet-5`, `claude-sonnet-5-5`, `claude-sonnet-5-6`, `claude-opus-4-5-20251101`, `claude-opus-4-6`, `claude-opus-4-7`, `claude-opus-4-8`, `claude-opus-5`, `claude-opus-5-5`, `claude-opus-5-6`, `claude-fable-5`, `claude-fable-5-1` and `claude-fable-5-2`. Two of them carry a date suffix. Together they form the supported model list for the beta offering of Enterprise Frontier Safeguards (EFS) to your customers.